Whenever something goes wrong inside the agent's run, a family-history app shows "Search failed" and hangs up. Its Go backend treats any error reported by the Claude Managed Agents session as the end of the job.

A session error event does not mark the end. Work can stay open after `anthropic.BetaManagedAgentsSessionErrorEvent` arrives, so the streaming loop in the Anthropic Go SDK (under `client.Beta`) reports `event.Error.Message` and carries on to the next event:

```go
switch event := stream.Current().AsAny().(type) {
case anthropic.BetaManagedAgentsSessionErrorEvent:
    fmt.Printf("\n[Error: %s]\n", event.Error.Message)
}
```

That case contains no exit. The backend leaves its `stream.Next()` loop on a terminated event, or on an idle event with a `StopReason.Type` other than `"requires_action"`. A failure of the stream itself is checked separately, through `stream.Err()` after the loop.